**Recipe: guarding a multi-model Python router before it compacts**

A service that routes conversations among Opus, Sonnet and Haiku models should confirm that the chosen model supports on-demand compaction, the beta Claude API feature that summarizes a conversation when the application asks. The model matters because the summarization call runs on the model named in the request, along with that request's system prompt, tools and thinking settings.

The set below lists the supported models in those three families. Fable and Mythos models also support the feature but are outside this router.

```python
import anthropic

client = anthropic.Anthropic()

SUPPORTED = {
    "claude-opus-4-6", "claude-opus-4-7", "claude-opus-4-8",
    "claude-opus-5", "claude-opus-5-5", "claude-opus-5-6",
    "claude-sonnet-4-6", "claude-sonnet-5",
    "claude-sonnet-5-5", "claude-sonnet-5-6",
    "claude-haiku-5-5",
}

def compact(model, history):
    if model not in SUPPORTED:
        raise ValueError(f"{model} is not on the compaction list")
    return client.beta.messages.create(
        model=model,
        max_tokens=16000,
        betas=["compact-2026-09-04"],
        messages=history,
        compaction={"type": "summarize"},
    )

history = [{"role": "user", "content": "Outline a release plan for our mobile app."}]
response = compact("claude-opus-5-6", history)
print(response.stop_reason)
```

Three points apply when adapting it. The method lives in the Python SDK's beta namespace, `client.beta.messages.create`. The `max_tokens` figure bounds the entire call, including any thinking, so a small value borrowed from short chat replies may leave too little room for a long summary. Finally, this version assumes conversations that have no system prompt or tools. Where a conversation has them, extend `compact` to pass the same ones that the other turns use.